**Starting a session on your own runners and getting control back**

A CI script that starts a Claude Code cloud session on a self-hosted runner gets the session's ID and a link to it, and then the command ends. Claude's answer isn't part of that output, so the script has to read the reply some other way, for example through a Stop hook on the runner. This create, print and exit behavior belongs to the `--environment` flag, used as `claude -p "<prompt>" --environment <environment-id>` in Claude Code v2.1.224 or later. It targets self-hosted environments, a public beta feature for Team and Enterprise plans.